**Two ways to ask Anthropic to serve git for a runner**

To have Anthropic serve git for sessions on a Claude Code self-hosted runner (self-hosted environments are a public beta for Team and Enterprise plans), you can change either the command line or the environment. First place the runner in a container or under a dedicated user, because enabling this replaces that user's global git config. In the environment, the setting is `CLAUDE_RUNNER_USE_GIT_PROXY=1`. On the command line, the flag is:

```bash
--use-anthropic-git-proxy
```

Either one enables the Anthropic git proxy.